Mark Richards, CEO of Presien, compared Claude with other models in Anthropic's case study, which does not specify a Claude version. "Other models struggled orchestrating complicated tool calls, or produced output that required significant human rework," he said. With Claude, by his account, "the adherence to instruction was precise, the generated content was genuinely usable," and Claude knew which of Presien's tools to call through its MCP server architecture without explicit instruction.